Giving an External Storage bucket a new name from the command line takes the storage's ID, an API key and one curl command to the Claude API:

```bash
curl https://api.anthropic.com/v1/organizations/external_storage/$EXTERNAL_STORAGE_ID \
    -H 'Content-Type: application/json' \
    -H 'anthropic-version: 2026-10-21' \
    -H 'anthropic-beta: efs-2026-10-01' \
    -H "Authorization: Bearer $ANTHROPIC_API_KEY" \
    -d '{"display_name": "x"}'
```

The new name, "x" here, is the value of `display_name`, and `$ANTHROPIC_API_KEY` follows `Bearer` in the authorization header. The endpoint that this command calls is the beta Update External Storage endpoint.